Understanding context across hundreds of pages, catching the details that decide case outcomes and maintaining absolute accuracy: these are the standards that legal AI must meet to match legal professionals. General-purpose AI models often fall short, having trouble with specialized legal terminology, overlooking critical nuances in contracts and not adapting to changed regulations. Both claims are Anthropic's, made in its customer story on Legora, the European company that builds legal tools on Claude.